Before connecting a new agent to an outside service, Olumide, a platform engineer at a furniture retailer, asks two questions: what decides which information gets sent out of the company's Azure environment, and how can the team avoid a round of failed first attempts?

For Claude in Microsoft Foundry hosted on Azure, an agent calls an external tool through the MCP connector, and the connector's scoping controls what data leaves the user's Azure environment. That makes scoping the setting for Olumide to study. The webinar "Claude in Microsoft Foundry: Tool Integrations in Practice", available on demand on claude.com, explains how that scoping works. It also answers his second question by covering the setup checks that get all five tools running correctly the first time: tool search, the MCP connector, web search, web fetch and structured outputs.